The failure-mode note is a deliverable of the `custom-connector` skill in Anthropic's Claude for Manufacturing plugin. It covers three things about a new connection to a plant system: how it breaks, what that looks like when it happens, and who fixes it. The skill tells Claude to say this "up front, while the customer is still paying attention," so that a failure is never something discovered for the first time in production.